Portfolio Review is part 4 of the `/pre-meeting` template in Anthropic's Claude for Financial Advisors plugin. Its performance table compares the household with a blended benchmark over five periods: quarter to date (QTD), year to date (YTD), 1-year, 3-year and since inception. Performance is labeled net of fees or gross of fees as the platform reports it. The same part covers top contributors and detractors, holdings by account, allocation versus target with drift, cash and flows, and gains, both unrealized and realized.